**Q: Our sales team runs on Pipedrive. I assume the Zapier connector for Claude only handles HubSpot and Salesforce?**

That assumption is mistaken, because Pipedrive is covered. For leads and CRM (customer relationship management) work, the Zapier connector's listing in the Claude marketplace names six systems: HubSpot, Salesforce, Pipedrive, Follow Up Boss, HighLevel and Zoho CRM. In these, Claude can add or update contacts and deals. The listing places this under its "Do it now" jobs, meaning one-off actions taken from chat, so your team could ask Claude to add a new contact or update an existing deal in Pipedrive during a conversation.